A sign-in page can appear partway through a task that a user has handed to Claude Duet. To continue past it, Claude Duet is able to ask the user's password manager for a login and then carry on with the work. This ability comes from the 1Password connector in the Claude marketplace. Coverage is incomplete, because there are some sites that it does not support.